**Claude Science desktop app: sign-in**

The Claude Science desktop app used a Claude account for sign-in. A person opened the app on a computer where it was already installed and then signed in with that account. Returning users were meant to sign in with the same Claude account they had used in the app before. The standalone app has since closed: access ended on December 16, 2026 (January 8, 2027 for Enterprise), and Claude Science is now in Claude.